**Why a plugin path is rejected in a Claude Code marketplace**

An entry path written as `./plugins\formatter` is refused when Claude Code runs on macOS or Linux, since a backslash follows the opening `./`. Rewriting it as `./plugins/formatter` fixes the problem. A path such as `./plugins/../formatter` has a different fault: `..` in the value causes a validation failure. Both checks apply to the relative path plugin source, the string form of `source` in a `marketplace.json` plugin entry.